AI Fluency for Scientists (beta), a Claude Academy course for working life scientists, sets out three abilities for learners to have by the end. They can get help analyzing sensitive data without sharing the data. They can ask for answers they can check, with the code, assumptions and sources shown. They can hand off a whole workflow and test whether the result can be trusted.